Each Friday evening, a fitness-studio chain wants a report on class bookings. The developer's script converts local time to server time by hand and then types the same request to the agent.

Both chores move into a deployment, the Claude Managed Agents resource that fires sessions on a schedule (beta, header `anthropic-beta: managed-agents-2026-04-01`). Its `schedule` is a cron object with three fields: `type`, `expression` and `timezone`. The deployment pairs it with `initial_events`, which carries the message that starts the work:

```json
"initial_events": [
  { "type": "user.message", "content": [{ "type": "text", "text": "Report on this week's class bookings." }] }
],
"schedule": {
  "type": "cron",
  "expression": "0 20 * * 5",
  "timezone": "America/New_York"
}
```

The expression `0 20 * * 5` means 20:00 on Fridays, and `timezone` names the zone. The same CreateDeployment request must also include `agent` and `environment_id`.